# How to dispatch tool calls in a tool search application

This procedure handles a Claude response whose `stop_reason` is `"tool_use"`, following the Python loop in the Claude Cookbook recipe "Tool search with embeddings" (November 24, 2025). It assumes a meta-tool named `tool_search` through which Claude asks for other tools, and requests that carry the beta header `anthropic-beta: advanced-tool-use-2025-11-20`.

**1. Walk through the content blocks.** `response.content` can mix `text` blocks with `tool_use` blocks. Print the text, and take `block.name`, `block.input` and `block.id` from each tool call.

**2. Check the name.** A `tool_search` call takes the search path. Every other name is a tool that your application has to execute.

**3. Read the search arguments.** `query` is required, so index it directly. `top_k`, the number of tools to return, is optional and falls back to 5. Pass both to `handle_tool_search`, the helper that runs semantic search and returns blocks shaped like `{"type": "tool_reference", "tool_name": "get_weather"}`.

**4. Build one `tool_result` per call.** Set `tool_use_id` to the call's `block.id`. For a search, `content` is the list of references; for an executed tool, it is a JSON string.

```python
tool_results = []
for block in response.content:
    if block.type == "text":
        print(block.text)
    elif block.type == "tool_use":
        if block.name == "tool_search":
            query = block.input["query"]
            top_k = block.input.get("top_k", 5)
            content = handle_tool_search(query, top_k)
        else:
            content = mock_tool_execution(block.name, block.input)
        tool_results.append(
            {"type": "tool_result", "tool_use_id": block.id, "content": content}
        )
if tool_results:
    messages.append({"role": "user", "content": tool_results})
```

Here `mock_tool_execution` is the recipe's demonstration stand-in for real services. The collected results join the history as a single `user` message.